**Are copies of my API traffic kept with Enterprise Frontier Safeguards, and can I clear them by changing settings?**

*On Claude Models on Google Cloud (Anthropic managed), if I reconfigure a workspace afterward, do stored requests go away? And can my team read them?*

Once your organization has access to Enterprise Frontier Safeguards (EFS, in beta), any workspace set up to retain data may hold copies of API requests and responses. That's true whether retention uses Anthropic-managed storage or a bucket you own. Changing workspace or organization settings afterward leaves the copies already kept in place.

Reading them is restricted. Your team can see a copy in only two cases: you've connected **Safety Case and Transcript storage**, or Anthropic has flagged that copy for your review.